**Q: Where do the machine hours come from in the Claude for Manufacturing RFQ-to-quote chain?**

They come from step 9 of the `rfq-to-quote` skill, the hours step, which runs through the `quote-build` skill. Claude is told to load `../quote-build/SKILL.md` and `../quote-build/reference/hours-ladder.md` first. Two paths feed the numbers: the CAM path is used where Fusion Manufacturing and plant cutting data exist, and the feature path is used always. For each operation the step produces setup hours and run minutes as low, expected and high values, and each value is labelled with its basis. Every toolpath is verified by geometry. No hours are computed for a line before the estimator's Gate 3 yes at step 8 or a recorded override.